**Auditing what an agent subscribes to**

An enterprise agent runtime that wants to know which MCP events its agents watch can look at the client SDK's subscription registry. It can also record every event-triggered action in a log. Both are possible because subscription state belongs entirely to the client. This audit path is enabled, though not required, by the Model Context Protocol Events extension (SEP-3415, created 2026-10-05), which prescribes no particular governance mechanisms and is built so that deployments can add them.